**Why a 529 handler misses an overloaded 503**

A handler for status 529 doesn't fire when the Claude API returns a 503 carrying `overloaded_error`; the 5xx handler does. Anthropic's SDKs classify by HTTP status and error code and not by the body's `error.type`. Code that should react to the type under any status must inspect it directly: `getType()` in PHP, `error_type()` in Rust, `type()` in Java, `Type()` in Go, `Type` in C#, and `type` in Python, TypeScript and Ruby.

```python
try:
    ...  # call the Claude API
except anthropic.APIStatusError as e:
    if e.type == "overloaded_error":
        print("overloaded")
```